Materiality thresholds, according to the variance-analysis skill in Anthropic's finance plugin, determine which variances require investigation and narrative explanation. The skill bases them on four factors. Financial statement materiality is typically 1-5% of a key benchmark such as revenue, total assets or net income. Line item size matters because larger items warrant lower percentage thresholds. Volatility matters because more volatile items may need higher thresholds to avoid noise. Management attention asks what level of variance would change a decision.